**MCP connections included with the productivity plugin**

Anthropic's productivity plugin includes MCP connections, its links to external work tools, in five categories. Chat is covered by Slack, for team context and message scanning. Email and calendar use Microsoft 365 for action item discovery. The knowledge base is Notion, for reference documents. Project trackers for task syncing are Asana, Linear, Atlassian, monday.com and ClickUp. The office suite, used for documents, is also Microsoft 365.